A private equity principal is evaluating a company that pays part of its staff's compensation in shares, with a much larger amount in one year than in the others. He asks how that expense should appear in adjusted earnings. The datapack-builder skill, which sits in the investment-banking plugin of Anthropic's financial-services GitHub repository, covers stock-based compensation among its common adjustments to EBITDA (earnings before interest, taxes, depreciation and amortization).

The skill describes adding it back as the industry standard for private equity analysis and treats it as a non-cash operating expense. The treatment should be consistent across all periods, so it is applied to every year shown. The data pack should also carry a note if the amount is unusually high or includes one-time grants, which is relevant to the principal's outlier year.